`migrate.grantTo` and `CMA_STORE__MIGRATE_GRANT_TO` name the database role that self-hosted Claude Managed Agents servers use, so it gets privileges on the new risk detection tables. You need one when the startup log has `lacks privileges` or `could not be checked`. On Kubernetes, set `migrate.grantTo` in your values file to the role's name and apply the change. If you run the migration yourself, set `CMA_STORE__MIGRATE_GRANT_TO` to the servers' role, run the command below as the role that owns the tables, and then restart the servers.

```bash
cma-server migrate
```